A developer at an insurance-claims platform wants to see which of her customers qualify for Anthropic's safeguards program. She asks the Claude API for the newest version of the list. One day the response is a 404 error, and a colleague reports getting an empty `data` list.

For a platform that matches its own customers against the Enterprise Frontier Safeguards (EFS) eligibility list, either symptom calls for the same checks. The credential must not come from the platform's internal organization. The organization must also be approved to offer EFS and must have accepted the EFS terms, since the download needs both. If the error remains or the list is empty after those checks, she should ask her Anthropic account team.

One case needs no fix: when a platform's customers apply to Anthropic directly, the 404 error on the newest list version is expected.